**Q: Someone mentioned that Anthropic has a frontend design "skill" on GitHub. Which repo, which path?**

The repository is `anthropics/claude-code`, and the full frontend-design skill definition sits at:

```text
plugins/frontend-design/skills/frontend-design/SKILL.md
```

The direct link on the `main` branch is https://github.com/anthropics/claude-code/blob/main/plugins/frontend-design/skills/frontend-design/SKILL.md.

Anthropic offers it as a further reference next to its shorter sample system prompt for frontend aesthetics. Both address the same problem: Claude Opus 4.5 and Claude Opus 4.6 are strong at frontend design, yet without guidance models can default to generic patterns that users call "AI slop." For a detailed guide on the topic, Anthropic also has a blog post on improving frontend design through skills at https://www.claude.com/blog/improving-frontend-design-through-skills.